**A conversation about showing users what a Claude agent is doing**

*Junior engineer:* Our research agent uses the Messages API with adaptive thinking and makes several tool calls. Users stare at a blank screen. Is it working during that time?

*Senior engineer:* Adaptive thinking lets Claude reason between tool calls, whether a task needs one call or many. It holds on to that reasoning across turns as long as we return the thinking blocks correctly, and they're required when we send tool results. By default the response leaves out the thinking text, so users see nothing.

*Junior:* What can we display?

*Senior:* We have three options. Progress updates are short notes that Claude writes between tool calls about what it found and what comes next. Thinking titles give a short status line while Claude thinks. A summary comes from `thinking={"type": "adaptive", "display": "summarized"}` in the Python SDK, though on Claude Opus 5.6 and Claude Sonnet 5.6 it arrives after the reasoning ends.

*Junior:* Titles sound right. Is there a catch?

*Senior:* They're in beta, behind the header `thinking-display-titles-2026-12-01`, and they have a data-handling limit. Thinking on `/v1/messages` is HIPAA eligible, but titles are the exception.

*Junior:* So an organization with HIPAA enabled would just get no titles?

*Senior:* The effect is stricter than that. When a HIPAA-enabled organization sends that beta header, the request returns a 400 error. Code running under such an organization has to omit the header, and the agent can still use thinking across its tool calls.